Pending is the status that an email invite to a shared Claude chat carries in the share dialog on claude.ai until the invited person opens it. The sharer can remove a pending invite at any time, and it expires after 30 days if it stays unopened. The status says nothing about whether the address belongs to a Claude account. Claude never discloses that to the sharer, and every invite looks the same until it is opened.